To keep control over what Claude can reach and do in a browser, users can allow or withdraw access to individual websites from Settings whenever they choose, and Claude checks with them before high-risk steps such as publishing, making a purchase or sharing personal data. Opting into the experimental "autonomous mode" still leaves certain safeguards in place for highly sensitive actions. Anthropic's August 2025 announcement presented these permissions as the first line of defense against prompt injection (hidden malicious instructions) in Claude in Chrome.